A developer who needs stronger reasoning from Claude on a complex task, along with a view of the step-by-step thought process behind the answer, can use extended thinking. With the feature on, Claude works through the problem before it delivers a final answer. That internal reasoning is output in content blocks of type `thinking`, and the insights it produces feed into the response that follows. Readable reasoning from Claude Sonnet 5.5 comes back as a summary, and only when the `thinking` parameter's `display` setting is `"summarized"`; the default leaves the thinking text empty.